Two engineers on a kitchen-renovation budgeting tool disagree. Their agent, running `claude-opus-5-6`, asked to save a cost summary under a file name that was already taken. One wants to refuse the write, and the other wants to replace the old contents.

Either design is acceptable for the Claude API memory tool, whose file operations are run by the application's handler. The tool description that Claude sees says `create` "creates or overwrites" a file, so a handler has to expect `create` calls on existing paths and decide how to treat them. The reference behavior refuses with `Error: File {path} already exists`:

```json
{
  "type": "tool_result",
  "tool_use_id": "toolu_01C4D5E6F7G8H9I0J1K2L3M4",
  "content": "Error: File /memories/costs.txt already exists",
  "is_error": true
}
```

Overwriting the file with the new `file_text` is the other valid implementation choice.